The maintainer of an automated bug-fixing service keeps a spreadsheet of per-token prices and is using it to decide whether to move to a newer Claude model. The spreadsheet answers the wrong question, because the service exists to close tickets, and the useful figure is what each closed ticket costs.

When choosing or switching models on Claude Platform, compare cost per completed task. For this service, that means running a set of its own tickets on each candidate model and dividing the spend by the number solved.

A newer model can move that figure up or down, so the upgrade should be tested on the service's own tasks before any switch. In Anthropic's coding tests, most upgrades cost less per solved task. That result is Anthropic-internal and directional, and it does not guarantee the outcome for a given workload, so the maintainer's measurement should decide.